A note telling a legal team to "loop in finance" leaves the real work undone, since nobody has yet written down what finance must do or what legal needs to learn from it. For that reason, when a company plans to hire abroad, Claude is directed to "Draft the ask" for each function involved, setting out its tasks and legal's concrete questions for it. This instruction is Step 3, "Cross-functional triggers," of the international-expansion skill in the employment-legal plugin of Anthropic's claude-for-legal repository.